`"closed"` is the state that the Claude Managed Agents (beta) TypeScript reference loop gives a tool call after seeing its result event: `user.custom_tool_result` matched by `custom_tool_use_id`, `agent.tool_result` by `tool_use_id`, or `agent.mcp_tool_result` by `mcp_tool_use_id`. Some calls leave without it. When the server closes a subagent's call, the stream may show just a thread status, so calls with the matching `session_thread_id` are deleted on `session.thread_status_terminated` and on a `session.thread_status_idle` that isn't `requires_action`. Both `session.status_terminated` and `session.deleted` clear every call.